# Worked example: `/ship` on native Windows, in VS Code

Dana uses Claude Code in VS Code on native Windows. She types `/ship`, the command that opens a pull request and then keeps working on it from the session. That ongoing work is a watch.

**First message: `Claude Code can't find GitHub CLI (gh)`.** Dana hasn't installed the GitHub CLI, so she installs it. She quits Claude Code and VS Code, because the terminal, editor, or app that hosts Claude Code has to be closed as well. In a new terminal she runs `gh auth login`, then starts Claude Code and runs `/ship` again.

**Second message: `I can't watch this branch:`.** This text, like `I can't watch the branch with git alone`, means that none of her remotes is on a GitHub host that `gh` is signed in to. Her company uses GitHub Enterprise, so she runs `gh auth login --hostname HOST` with her server's host and repeats `/ship`. On another host, she would follow the fix named in the message or the lines above it, such as pushing the branch first.

**Third message: `didn't commit or push anything`.** VS Code and the Desktop app can use this wording, and the causes there include sandboxing turned on and some hooks. A hook is the cause for Dana. She commits on a branch other than the default branch, opens the pull request herself, and runs `/ship` with the same arguments.

**A public repository, later that week.** `/ship` prints `from this window /ship doesn't push to a public one`. The related message is `For a public repository /ship doesn't commit anything for you`. Dana commits on a non-default branch, switches from VS Code to a terminal session, and runs `/ship` there.